**Q: I've shipped apps on Zoom's native Meeting SDK before. I saw event emitter code in the React Native wrapper's Android bridge, so I assume I'll get the same events there. Correct?**

That assumption isn't safe. The Zoom plugin for Claude (anthropics/knowledge-work-plugins) lists this under event model limitations in its React Native Meeting SDK notes. According to those notes, the Android bridge does include emitter plumbing, which is the code you noticed, but its supported event set is empty.

The notes say not to assume parity with native event coverage without custom extension. If your app depends on events you know from the native SDK, plan for extending the Android bridge yourself.